**We have nothing written down, no location list and no termination checklist. Can the employment-legal interview leave me with something I can hand to HR?**

It can. The cold-start-interview skill of the employment-legal plugin, in Anthropic's claude-for-legal repository, tells Claude to offer standalone write-ups when you had no documents to upload. If you shared no jurisdiction list, Claude offers a jurisdiction table holding the footprint data it just captured, in a format that is easier to edit as the company grows. If you shared no termination checklist or severance template, it offers a termination-review checklist and a high-risk-flag memo, formatted so that HR partners can read them "without a legal decoder". Each offer comes at the end of the relevant part of the interview.